**Field guide: messages and buttons you may notice in Claude Code 2.1.277**

Several improvements in Claude Code 2.1.277 (September 18, 2026) show up as a new message or control. Each entry explains what you are seeing and what to do.

**Your prompt is shown back to you before sending.** It contained invisible Unicode formatting or tag characters. Claude Code removed them and is displaying the cleaned prompt for review. Read it before it goes out.

**A permission prompt names an `rm` command and suggests `${VAR:?}`.** This is the dangerous-rm prompt. The release made it identify the flagged command and propose the guard, which lets headless runs recover. In shell, `${VAR:?}` aborts when the variable is unset or empty:

```bash
rm -rf "${TMP_DIR:?}/out"
```

**`claude plugin install` mentions a newer version.** The plugin is already installed and the marketplace has a later release. The message names `claude plugin update`, which is the command to run.

**VS Code says sessions were archived.** The extension gained a one-time notice for the automatic archiving of inactive sessions. The Archived sessions group received an "Unarchive all" action in the same release.

**VS Code shows new controls.** Responses got a Copy response button, matched by a typed `/copy`. The panel menu got a Sign out row, with `/logout` in the typed command menu. The agent map, which a typed `/tasks` opens, started including background shells and other running tasks, each with a Stop.